**What MCP filesystem proposals must define for the group to succeed**

Listing scoped to a URI, traversing directories, searching on the server side, and the supported ways to read (bulk reads included), write and inspect metadata all need a definition for Model Context Protocol (MCP) Resources. The MCP Filesystems Working Group measures its success partly by whether those definitions get accepted. The vehicle for them is at least one proposal of the kind called an Extensions Track SEP.